**`subscriptions/listen`: notification types and tagging**

`subscriptions/listen`, introduced in revision 2026-07-28 of the Model Context Protocol (MCP) specification, lets a client opt in to specific notification types: `toolsListChanged`, `promptsListChanged`, `resourcesListChanged` and `resourceSubscriptions`. The server acknowledges and tags notifications with `io.modelcontextprotocol/subscriptionId`. Request-scoped notifications are an exception and do not appear on this stream. Messages such as `notifications/progress` and `notifications/message` continue to flow on the response stream of the request they relate to.